**Q: Am I right that a host in a Zoom Video SDK web session can turn captions off for all participants, and also pin the transcription language?**

Yes on both counts. The live transcription guide in the partner-built Zoom plugin for Claude lists two host controls on the transcription client, the object returned by `client.getLiveTranscriptionClient()`. `lockTranscriptionLanguage(true)` locks the transcription language and `false` unlocks it. `disableCaptions(true)` disables captions for everyone and `false` enables them. Since the second method is named for disabling, `true` is the value that switches captions off. Both calls are awaited:

```javascript
await transcriptionClient.lockTranscriptionLanguage(true);  // Lock
await transcriptionClient.lockTranscriptionLanguage(false); // Unlock

await transcriptionClient.disableCaptions(true);  // Disable
await transcriptionClient.disableCaptions(false); // Enable
```